**Q: Quick check before I write the client: fetching a Code Artifact's current content from the Claude Compliance API is a chunked stream with no length header?**

That's correct. The endpoint "Download Code Artifact Content" streams an Artifact's current content as the response body, in chunks with no `Content-Length`:

```http
GET /v1/compliance/apps/code/artifacts/{artifact_id}/content
```

It needs only the `artifact_id` in the path, with no version ID. If you want a specific version of the Artifact, the Claude Compliance API has `GET /v1/compliance/apps/code/artifacts/{artifact_id}/versions/{version_id}`, which delivers its content the same way, chunked and without `Content-Length`.